**Checklist for the window while a summary is in flight?**

*I'm writing the invariants for our conversation store. A background compaction request to the Claude API is out. What must stay true until it resolves?*

Three things, for background compaction (beta `compact-2026-09-04`), where a summary is requested while the chat goes on:

1. Every new turn is appended to the full history.
2. Messages already in the history are left exactly as they are, with no edits.
3. Only this one compaction request exists. Launch another only after it has been swapped in or has failed.

A response whose `stop_reason` is anything other than `"compaction"` counts as a failure for the third rule, so at that point you keep the full history and may start a new request.